# Glossary: five terms in Resumable Messages debugging

Resumable Messages is a beta feature of the Claude API that lets a client resume an unfinished turn. These terms come up when a turn goes wrong.

**Resumption token.** The value that a client sends back to resume a turn. If the API can't resume from a request, it returns an error. It does not quietly start the turn over.

**`error.details.error_code`.** The field of a 400 `invalid_request_error` response that says why resumption failed. It holds one of four codes: `resumption_request_changed`, `resumption_token_invalid`, `resumption_token_unusable` or `resumption_token_required`.

**Token scope.** The boundary inside which a token works. A request from outside it gets `resumption_token_unusable`, and sending it again from inside the scope solves the problem. The same code also appears when the token has expired or when the API can't use it. Resending doesn't help in those two cases, so the client continues the turn without a token.

**Fallback credit token.** A different token from the resumption token. It originates in a request that didn't use Resumable Messages, so the retry that carries it has to leave out `resumption` as well. When a request has a fallback credit token and no resumption token, the API answers with `resumption_token_required`.

**Replayed delta.** A stream delta marked `replayed: true`. It explains a display that shows the same output twice. A client hides such a delta when the user has already seen that output, but it still uses every delta, replayed or not, to build the content block.